**Q: My understanding is that the Prior Authorization Review Skill runs in two stages, with a person involved in each. Correct?**

That's right. Anthropic's Prior Authorization Review Skill, in the Claude for Healthcare plugin, has two subskills. Subskill 1, Intake & Assessment, takes in the prior authorization request and produces a recommendation. Subskill 2, Decision & Notification, finalizes the authorization decision with human oversight and generates the provider notification. Each has its own human decision point. After the first, the professional reviews the AI recommendation and its supporting evidence before moving to the decision phase. In the second, the professional must explicitly confirm, reject, or override the recommendation.